Impel is an automotive company that builds vertical AI solutions, meaning AI products specialized for one industry, for automotive dealers and OEMs (original equipment manufacturers). Its products include digital voice assistants that field dealership calls. Anthropic's customer case study on Impel lists the company as medium-sized and located in North America. Impel has nearly 500 employees, and more than 150 of them are customer-facing reps.